A widget on an iPhone or iPad Home Screen can cost money while the Claude app is closed. With the widgets that Claude makes in a chat (a beta on Pro, Max, and Ultra), this happens after the plan's limit is used up. From then on, making a widget, changing one, each answer from Claude, and each safety check draw on usage credits if those are on. Someone who turned on auto-reload may see more credits bought. When no credits are available, a widget that asks Claude displays the message "Usage limit reached."